Buyers keep forgetting to tell a woodworker what name to put on their cutting boards, and he ends up chasing them by message. He would also like to charge a little more for engraving and let some customers send a picture for him to work from.

In the Create Listing for Etsy plugin from the Claude marketplace, the `add-personalization` skill addresses this. Personalization fields are the places on an Etsy listing where a buyer supplies custom details, and the skill sets them up. A field can be a name to engrave, a choice list or a photo upload. The skill adds clear instructions for the buyer, and an extra price is optional. The woodworker could ask for a name field with an added charge and a photo upload. The skill is meant for sellers of custom or personalized items.